**Many questions, one handbook: building the content list in Python for Claude**

When each new question about a long handbook should get a cited answer and reuse cached input, only the question needs to change between Claude Messages API calls. This Python helper builds the user message content for a model such as `claude-opus-5-6`:

```python
def build_content(long_document, question):
    return [
        {
            "type": "document",
            "source": {"type": "text", "media_type": "text/plain", "data": long_document},
            "citations": {"enabled": True},
            "cache_control": {"type": "ephemeral"},
        },
        {"type": "text", "text": question},
    ]
```

Later calls gain from the cache only if the handbook is at least the minimum cacheable length. The two keys responsible are `citations`, which turns on cited answers, and `cache_control`, which caches the document.